A small team making a recipe app runs its builds on a hosted CI service. They want any build of their main branch to reach the Claude API, so their draft access rule checks only the branch.

That draft is too open. In Workload Identity Federation, an issuer is the service that signs a workload's identity tokens, and a federation rule decides which tokens are accepted. A hosted CI service's issuer serves many customers. Every rule on such an issuer must name the team's own organization, project, or repository on that platform. Without that, the rule would accept tokens from all of the issuer's customers.

The Claude API rejects unpinned rules on certain shared issuers, including GitHub Actions and GitLab.com. For other issuers, that check can't be counted on, so the team adds the identifying match to its `anthropic_federation_rule` itself. On GitHub Actions, the claim to use is `repository_id`.